Every feature Diego ships with Claude Code follows the same routine: he asks for a bug hunt, waits, asks for a cleanup, waits again, then asks for a behavior check. As the only backend developer at his startup, he spends much of his afternoon typing the next step.

A chained verification loop removes those handoffs from his plate. In this Claude Code pattern, one skill calls another at its end, so several verified handoffs run end-to-end. Delba de Oliveira's article on verification loops says the chain runs the whole dev cycle on its own, and the developer steps in only when something escalates back to them.

To build one, Diego writes each skill's ending so that it invokes the next skill, or writes a wrapper skill that invokes them in order. Chained loops can increase token spend, so he should test the chain before using it broadly.